The head of a research department wants her analysts to use a wider set of Claude models at higher effort, while the support team sticks to a smaller set. So far she has circulated a memo asking people to choose carefully.

Custom roles on Claude Enterprise plans enforce this directly for members whose role is "Custom." Each role controls which Claude models it can use and the maximum effort level members can select on each model. These settings live on the Models tab of the role editor, which also holds the role's default model and default effort level.

An Owner, a Primary Owner, or someone in a custom role with Identity & Access set to "Can manage" opens Organization settings > Roles, edits each role's Models tab, and assigns the roles to the right groups. A role can't grant a model disabled at the organization level.